**Any sample wording for getting Claude in Slack to look things up, like metrics, policies or sales deals?**

Claude Tag has a starter prompt for each of those. For a data question:

```text
show signup growth by week, and explain the dips discussed above
```

For finding an answer in the docs:

```text
what's our policy on data retention, and which doc says so?
```

For pulling the state of a deal:

```text
what's the state of the Acme renewal?
```

Swap in your own metric, policy topic or account name. What Claude can do differs from one Slack channel to another, so in a new channel it helps to first ask `@Claude what can you access from this channel?` before you send a lookup.